**One port per module in Zoom Rivet samples**

A separate port for each module is the arrangement found in Zoom Rivet samples that combine several modules; the modules do not share a single port. Zoom Rivet is an orchestration layer whose module clients are created with auth and receiver options. The observation about unique ports comes from the sample validation done for the Rivet SDK skill in the partner-built Zoom plugin for Claude.